A rotation student notices that her annotated dataset holds far fewer genes than the file she started with, and she asks what the annotation pipeline did to the data before training.

She had run `transfer_labels`, the complete scANVI pipeline in the scvi-tools label transfer guide of Anthropic's bio-research plugin. It copies the reference's `X` into `layers["counts"]`, selects highly variable genes (3000 by default, set by `n_top_genes`) and subsets the reference to them:

```python
adata_ref.layers["counts"] = adata_ref.X.copy()

sc.pp.highly_variable_genes(
    adata_ref,
    n_top_genes=n_top_genes,
    flavor="seurat_v3",
    batch_key=batch_key,
    layer="counts"
)
adata_ref = adata_ref[:, adata_ref.var["highly_variable"]].copy()
```

Her own data, the query, must use the same genes as the reference. The function therefore subsets it to the reference's `var_names` and gives it its own `counts` layer:

```python
adata_query = adata_query[:, adata_ref.var_names].copy()
adata_query.layers["counts"] = adata_query.X.copy()
```